**Claude found a nice icon for my slide. Did Microsoft see anything about me or my deck when it looked that up?**

Microsoft receives the search words but not your account or email address. With a Claude account sign-in, when Claude for M365 searches Microsoft's icon library in PowerPoint, the words Claude writes pass through Anthropic's server at `pivot.claude.ai` and on to Microsoft's icon service. The add-in asks Claude for a single noun, such as "chart". That is a request rather than a limit: the add-in does not restrict what Claude writes, so the search words can reflect your conversation or the content of your presentation.